"Do I need to put a second company card on file?" asks the solo developer of a veterinary clinic scheduling tool. She already pays for her servers through Azure and dislikes the spreadsheet she keeps to reconcile invoices from a dozen vendors. She is about to add Claude for drafting appointment reminders.

With Claude in Microsoft Foundry, she pays for Claude usage through the Azure Marketplace. The usage is billed in Claude Consumption Units, the billing unit for Claude on Foundry, and she manages the costs through her Azure subscription. That billing applies to Claude in both deployment types offered in Foundry resources, Global Standard and US Data Zone Standard. An active Azure subscription is a prerequisite for using Claude in Foundry at all, and hers already meets it. Rates are published under Claude in Microsoft Foundry pricing.